# Namespaced plugin skills in the Claude Agent SDK

A plugin is a directory of extensions for Claude Code, and the Claude Agent SDK can load one from a local path. Among the things a plugin may carry are Agent Skills. Each skill under the plugin's `skills/` folder gets a subdirectory of its own that holds a `SKILL.md` file, so a skill called `greet` is defined in `skills/greet/SKILL.md`.

Once the plugin is loaded, the skill is known by a longer name. The SDK automatically puts the plugin's name in front, separated by a colon, so that names do not conflict. In a plugin named `my-plugin`, the `greet` skill becomes `my-plugin:greet`.

A plugin skill can start in two ways. Claude may invoke it autonomously when it is relevant. The application may also invoke it directly, by sending `/plugin-name:skill-name` as the prompt. This TypeScript program takes the direct route:

```typescript
import { query } from "@anthropic-ai/claude-agent-sdk";

for await (const message of query({
  prompt: "/my-plugin:greet",
  options: {
    plugins: [{ type: "local", path: "./my-plugin" }]
  }
})) {
  if (message.type === "assistant") {
    console.log(message.message.content);
  }
}
```

The `plugins` option tells the session where the plugin lives. Its `type` must be `"local"`, the only value the SDK accepts, and a relative path such as `./my-plugin` is resolved against the `cwd` option. `query()` yields a stream of messages, which the program consumes with `for await`. The reply is in messages whose `type` is `"assistant"`, and its content sits at `message.message.content`.